An audio engineer hands a developer a set of jingles at 44100 Hz and asks whether they can go straight into the company's Zoom Video SDK app on Windows as a virtual microphone feed.

They cannot go in unchanged. The Send Raw Audio example in the Zoom plugin, from Anthropic's knowledge-work-plugins repository, sets out the format that raw audio must have: uncompressed PCM, 16-bit signed samples, mono (1 channel), little-endian byte order, and a sample rate of 32000 Hz. It stresses the last point: "The SDK requires exactly 32000 Hz sample rate."

The jingles can be converted with the example's FFmpeg command, where `-f s16le` gives 16-bit signed little-endian PCM, `-ar 32000` sets the rate and `-ac 1` makes it mono:

```cmd
ffmpeg -i input.wav -f s16le -ar 32000 -ac 1 output.pcm
```